The **Add certificate** modal window registers a CA certificate on an MCP tunnel (research preview on Claude Platform). It offers three input methods in the Claude Console: pick a `.pem`, `.crt`, or `.cer` file with **Choose file**, drag the file onto the text area, or paste the PEM block directly. Files must be 8 kB or smaller. The window rejects private-key material, and it rejects any content that isn't a `BEGIN CERTIFICATE` block.